To learn when a Zoom meeting began, how long it lasted or who joined, a webhook server looks inside `payload.object`. The `meeting.started` event supplies `start_time` and `meeting.ended` supplies `duration` in minutes, each alongside `id`, `uuid` and `topic`. The `meeting.participant_joined` event supplies a `participant` with a `user_name`:

```javascript
const { participant } = payload.object;
console.log(`Participant joined: ${participant.user_name}`);
```

The functions that read these fields are `handleMeetingStarted`, `handleMeetingEnded` and `handleParticipantJoined`, in the Zoom plugin's webhook server example in Anthropic's knowledge-work-plugins repository.